**A `null` run id on a newly opened thread**

Finding `null` where a run id might be expected is normal in Claude Managed Agents (beta) multiagent sessions. It says that the new thread is not part of a dynamic workflow run, the mechanism an agent uses for work with many pieces, such as hundreds of documents. Threads that do belong to such a run carry that run's id instead. The field is `workflow_run_id`, and it appears next to `session_thread_id` and `agent_name` in the event the session stream sends when a thread comes into being, `session.thread_created`.